The marketing team at a travel booking company is four people. Their manager, Adaeze, has tried software that arrived with no human help, and she does not want to repeat that. She is looking for something that shows how her brand is doing, helps carry out plans in the channels that matter, and comes with people behind it.

According to AirOps, its offering combines software and staff. The AirOps platform and agents are powered by Claude and supported by AirOps' team of experts. AirOps says that together they help marketers do three things: analyze brand performance, execute strategy across key channels, and stay ahead of competition. These are AirOps' claims in its Claude Marketplace listing for the AirOps AI Marketing Platform, which is where Adaeze would find the product if she decides to pursue it.